**Control plane and data plane in Claude Managed Agents**

In the recommended Claude Managed Agents setup, the control plane means creating and updating agents and environments, and the `ant` CLI owns it. The data plane means running sessions with a stored agent ID, and application code owns that. For a Ruby project, definitions are kept as version-controlled files synced with `ant apply`, while the application calls `client.beta.sessions.create` and passes the ID of an agent that already exists.